**`BetaOrganizationUser`**

`BetaOrganizationUser` is the object type that the Claude API's Get User endpoint returns. Get User, called as `GET /v1/organizations/users/{user_id}`, retrieves a member of the organization by user ID, and the `BetaOrganizationUser` object in the response represents that member. The endpoint is documented among the beta organization endpoints of the Claude API reference, and the type's name begins with `Beta`.